A terminal shows `429` after a plugin upload command, which seems to say that the Claude Plugins API kept nothing. That status describes just the last attempt, and a hidden earlier one might have stored the files. The same doubt applies to a final `409` that lacks an `error_code`, so in both cases verify what was stored prior to resending. Unlike SDK clients, where retries can be set to zero, the `ant` CLI retries by default and cannot be told to stop.